**Q: Someone told me Claude Code "mods" replaced hooks. Do I have to rewrite my shell hooks in JavaScript now?**

No. Your shell command hooks keep working alongside mods, and so do HTTP, MCP tool, prompt and subagent hooks.

A mod is a particular kind of Claude Code plugin: one that registers hooks as JavaScript functions. Claude Code calls those functions inside its own process, and they can draw in the interface as well as act on events. A mod is therefore the option to look at when you want hook logic that puts something into Claude Code's interface. If your shell scripts already do what you need, you can leave them as they are.